**Limits of the refusal note on Claude Opus 5.6**

The refusal note, sent in a `user` message to tell Claude Opus 5.6 that a safety classifier stopped its response, has a benefit, a side effect and a limit. In Anthropic's testing the model argued with refusals less often after receiving it. The side effect was a greater tendency to leave the other parts of the stopped request unfinished. The limit is that the note doesn't prevent further refusals: while the refused request stays in the conversation, another refusal is possible until the context is reset.